An existing Anthropic commitment can be used for Claude usage in Tines 3B, and so can pay as you go, though some credits are not usable. A subscription charged by Tines 3B, if there is one, is billed separately. These are the payment terms of linked billing, the beta arrangement in which a customer links a directly billed Claude Platform organization in Tines 3B and Anthropic bills the Claude usage.